Reviews outlive their sessions in self-hosted Claude Managed Agents. When you delete a session, whatever risk detection recorded while checking it for risky acts remains in your database, and by default it never expires. An operator who wants reviews and past checks to age out needs a retention period, and should know that the resulting deletion is irreversible. That period goes in `risk_detection.retention_age` (environment variable `CMA_RISK_DETECTION__RETENTION_AGE`), which starts with no value and needs the change applied after you set it.